**Code review: values for the Agent Proxy egress check**

A teammate submitted changes to `egress-check.sh`, the script that tests the egress rule on self-hosted Claude Code runners using the self-hosted Agent Proxy (public beta). The runners are containers, and direct API access was never opened for them.

```bash
API_IP=$(getent hosts api.anthropic.com)
DNS_IP='10.0.0.2'
UPSTREAM='git.internal.example 443'
NODE='10.0.0.5/24 10250'
DIRECT_API_OPEN=yes
```

**`API_IP`:** Look up the Anthropic API's address on another machine and paste it in. The script expects name lookup on the runner to be blocked.

**`DNS_IP`:** This is fine if `10.0.0.2` is the cluster's DNS service or the VM's upstream resolver.

**`UPSTREAM`:** Replace the host name. The value is the IPv4 address and port of an internal host that our sessions call.

**`NODE`:** Drop the `/24`, since addresses go in without prefix lengths. Add each IPv6 address of the host other than `::1`, and keep an open port at the end. Don't commit a fixed value either: for a pod or container, `NODE` is set before each run, after that pod or container is running.

**`DIRECT_API_OPEN`:** Change this to `no`. The value `yes` is only for runners with direct API access opened, and it makes the script request `https://api.anthropic.com/v1/models` at `API_IP` and expect a 401 answer. With `no`, the script checks that `API_IP` on port 443 is blocked.

**Credential addresses:** The unchanged loop tests port 80 on six cloud credential addresses:

```bash
for a in 169.254.169.254 169.254.170.2 169.254.170.23 fd00:ec2::254 fd00:ec2::23 fd20:ce::254; do
  blocked "cloud credentials at $a" "$a" 80
done
```

The `blocked` function prints `FAIL` if a TCP connection succeeds and `PASS` otherwise. If our cloud uses another credential address, add it to this list.